**Does leaving Bedrock mean a new vendor and new credentials?**

The lead developer of a museum audio-guide app wants to move its Claude calls from Amazon Bedrock to Claude Platform on AWS, the Anthropic-operated offering. Her manager fears a new supplier to pay, a new login system, and spend that stops counting toward the museum's AWS commitment.

Three things carry over:

1. AWS IAM with SigV4, the AWS request-signing scheme, remains an authentication method. The signing context does change: the service name becomes `aws-external-anthropic`.
2. AWS remains the invoicing party.
3. AWS commitment retirement continues.

One billing detail differs. On Bedrock, Claude is billed as a native AWS service, while Claude Platform on AWS is billed through AWS Marketplace. The invoice still comes from AWS, but through that other channel, so she should tell whoever reconciles the bills.